**Different words for the same two key operations**

Two colleagues setting up a customer-managed encryption key (CMEK) on Claude Platform may describe the same work differently. The one using the Claude Console talks about adding and verifying a key, after the **Add key** and **Verify** labels. The one writing Python against the Admin API talks about creating and validating an external key. Adding corresponds to `client.organization.external_keys.create`, and verifying corresponds to `client.organization.external_keys.validate`.

```python
validation = client.organization.external_keys.validate("ekey_<id>")
```